The Roles table for Zoom Contact Center, in the granular OAuth scopes reference of the partner-built Zoom plugin for Claude, lets two scopes serve two endpoints each. `contact_center:write:role:admin` is listed for Create a role and Duplicate a role, and `contact_center:delete:role:admin` is listed for Delete a role and Delete role privileges. Get a role uses `contact_center:read:role:admin`, Update a role uses `contact_center:update:role:admin`, and List roles uses `contact_center:read:list_roles:admin`.